The trade-study-report skill, part of the Claude for Manufacturing plugin in the GitHub repository anthropics/claude-plugins-official, instructs Claude to run a sensitivity analysis on every trade study. A trade study ranks options by scoring them against weighted criteria, and the sensitivity analysis varies those weights to see whether the ranking holds. The skill's rule is unconditional: "This runs every time. It is never optional." A ranking that looks certain does not excuse the step, and neither does a shortage of time before the review.